**Supplying the MCP Inspector's encryption passphrase from a file**

The MCP Inspector's file secret store, which keeps credentials on disk, can be encrypted with a passphrase. The preferred method is to put the passphrase in its own file, as Docker and Compose secrets do, and pass that file's path in `MCP_INSPECTOR_SECRET_KEY_FILE`. A newline at the end of the file is harmless, since trailing line breaks are stripped. A store that will neither read nor write is the result when the passphrase file does not exist, cannot be read, or is empty.